Code intelligence and analysis for Rust in Claude Code come from a language server plugin named rust-analyzer-lsp. Anyone looking for it will find it on GitHub under anthropics/claude-plugins-official, the repository that serves as the home of Anthropic's own plugins and of the `claude-plugins-official` marketplace for Claude Code. Within that repository it lives in the `plugins` folder, alongside the other plugins developed and maintained by Anthropic.